Once organization setup for Claude Platform on AWS is finished, the AWS Console asks you to create a workspace, and you should note the value that identifies it. Two places show it: the Claude Console, and the **Workspaces** area of the service page in the AWS Console. You can recognize it by the prefix `wrkspc_`, after which comes an alphanumeric string. That value is the workspace ID.